Up to 20% of qualified business income (QBI) can be deducted, an amount that matters to many small businesses, yet Claude's base tax estimate does not include it. Claude instead flags the omission and leaves the deduction for the accountant to apply. The deduction still appears in the formula for adjusted net income, beside half of the self-employment (SE) tax:

```
Adjusted net = net profit − (SE tax ÷ 2) − QBI deduction (if applicable)
```

This handling is specified by the tax-season-organizer skill in Anthropic's Small Business plugin.